**Skills required by the Zoom plugin's AI-powered Team Chat bot**

The Zoom plugin's use case "AI-Powered Team Chat Bot with LLM Integration", in Anthropic's knowledge-work-plugins repository, names four skills. `zoom-team-chat` is the primary skill and supplies the chatbot functionality. `zoom-rest-api` covers meeting creation and user management. The other two are marked optional: `oauth` is for user authentication flows, and `zoom-meeting-sdk` is for advanced meeting integrations.